A yes-or-no prompt rendered in chat can answer back with one of two user messages, "Confirmed." or "Cancelled.", depending on whether the Confirm or the Cancel button is clicked. The prompt's wording comes from the tool, which returns `JSON.stringify({ message, confirmLabel? })` as text content. A supplied `confirmLabel` replaces the confirm button's text:

```javascript
app.ontoolresult = ({ content }) => {
  const { message, confirmLabel } = JSON.parse(content[0].text);
  document.getElementById("msg").textContent = message;
  if (confirmLabel) document.getElementById("confirm").textContent = confirmLabel;
};
```

The widget is the confirm dialog template of the `build-mcp-app` skill in the `mcp-server-dev` plugin.